MDM deployment of Claude Desktop for macOS takes two steps for an administrator on a Team or Enterprise plan. First, the administrator uploads the PKG, the standard macOS installer package, to the organization's MDM (mobile device management) solution: Jamf, Kandji or Microsoft Intune. Second, the administrator deploys that package from the MDM solution to the target machines.